**What fields explain an Inference hooks breaker trip?**

Three fields on the `inference_hooks_circuit_breaker_tripped` activity, returned by the Compliance API's `GET /v1/compliance/activities`, describe it. `fail_mode` shows the failure handling in effect at the time of the trip: `"fail_open"` means requests proceed uninspected, and `"fail_closed"` means they are rejected. `trigger_reason` names the kind of failure that crossed the threshold; currently it is always `"webhook_error"`, which stands for repeated failures of calls to your organization's Inference hooks endpoint. The optional, nullable `surface` identifies the product surface of the request whose failure tripped the breaker, for example `"claude-ai"` or `"claude-code"`.

```json
{
  "type": "inference_hooks_circuit_breaker_tripped",
  "fail_mode": "fail_closed",
  "trigger_reason": "webhook_error",
  "surface": "claude-code"
}
```

This excerpt omits other fields such as `actor`.